**When we roll out new hosts, `SIGTERM` starts draining the sessions on our Claude Code self-hosted runners. Can they keep going for a while instead?**

Use `--defer-shutdown-max-min <n>`, available in Claude Code v2.1.238 or later. On the first `SIGTERM` or `SIGINT`, the runner keeps serving the sessions already attached instead of draining them. N minutes later it releases whatever is still attached and exits. The default, `0`, disables this.

Raise your host's stop timeout before you set it. The environment variable is `SELF_HOSTED_RUNNER_DEFER_SHUTDOWN_MAX_MS`, which takes milliseconds, while the flag takes minutes. Self-hosted environments are in public beta on Team and Enterprise plans.